Does a Claude Managed Agents (beta) consumer miss part of the agent's reply if it pays attention only to buffered events? It does not. Those events form a complete, correct stream by themselves, and the buffered `agent.message` is always authoritative for response text. What such a consumer gives up is seeing the text early, which is the job of the preview events that it passes over, `event_start` and `event_delta`.